**A TTL suggestion is never rejected in MCP webhook subscribe**

A client that suggests a webhook lifetime the MCP server won't grant receives an adjusted grant, not a failure. The Events Extension for MCP (SEP-3415, created 2026-10-05) has no way to reject a TTL value, and clamping in either direction announces itself in the response. Client code therefore shouldn't treat a difference between its `ttlMs` and the server's answer as a fault. It should time its repeated `events/subscribe` calls from the field that holds the actual grant, `refreshBefore`.